**Lowercase the profile ID on Google Cloud**

User profile IDs mix capital and small letters, but on Google Cloud the customer converts theirs entirely to lowercase before putting it on a key. Azure does the opposite and keeps the capitals. The lowercase value sits next to the organization label and doesn't replace it, and what the platform gets back afterward is the full resource name of the key. The label holding the value is `anthropic-efs-user-profile`, required on Google Cloud KMS keys that customers hold under Enterprise Frontier Safeguards (EFS) on Claude Platform.